Felix, a contractor automating reports for a manufacturing client, gets agent replies where the proposed steps sit between `<plan>` tags amid other commentary. His string-splitting hack sometimes returns a blank or a single line.

The Claude Cookbook's chief of staff agent has a Python helper for output from plan mode, the Claude Agent SDK setting (`permission_mode="plan"`) in which an agent plans without acting:

```python
import re

def extract_plan_from_xml(text: str | None, min_length: int = 200) -> str | None:
    if not text:
        return None
    match = re.search(r"<plan>(.*?)</plan>", text, re.DOTALL)
    if match:
        extracted = match.group(1).strip()
        if len(extracted) > min_length:
            return extracted
    return None
```

The regular expression captures what lies between the tags, and the result counts only if it is longer than `min_length`, 200 characters by default, which prevents empty matches. Otherwise Felix receives `None`. He should also check Write tool calls and Claude's internal plan directory, since plans can appear there.